**Which blocked delete can you clear yourself?**

Of two reasons the Admin API declines to delete an External Storage (Anthropic's record of your bucket for Enterprise Frontier Safeguards, in beta), one is yours to fix. A bucket listed in your organization's policy can be removed from that policy in the Claude Console, after which you resend the delete. A bucket that a workspace has used keeps an `active` or `draining` status past its final detach, and you need your Anthropic account team. In `error.details.error_code`, the first appears as `external_storage_in_workspace_policy` and the second as `external_storage_in_use`.